**Empty allow list, excluded server, or invalid entry**

An empty `allowedPluginMcpServers` list is what an administrator of Claude Desktop on 3P (third-party) should look for when a plugin's remote MCP server shows "Your organization’s policy doesn’t allow `<server-name>` to run." or "Disabled by your organization". A server that `allowedPluginMcpServers` or `deniedPluginMcpServers` keeps out, or an entry that isn't valid, is what to look for with the less definite wording, "Your organization’s policy may not allow `<server-name>` to run."